**Trusting a measured speedup**

One configuration of a Claude API app looks faster than the baseline on the eval, and the question is whether the gap is real. Before accepting it, check that runs of the configurations were interleaved, that the same client and path measured all of them, and that both the retained configuration and its baseline got three full passes. Where the result remains unclear, the honest report is "can't tell". Together these checks form the noise rules that every delta in a latency hill-climb has to clear.